The repair bill on one test claim is smaller than the policy's deductible, and a machine learning engineer wonders whether the leftover deductible should come out of the tow truck charge. His agent is working a task from desk_agent, the auto claims eval in the anthropics/claude-cookbooks repository.

It should not. Step 9.7 of the eval's fictional Acme Insurance manual states that the deductible does not apply to towing or rental. The deductible is taken only from the vehicle amount, where step 9.6 stops the subtraction at zero, so nothing spills over onto the other two items. How much towing is payable is set by manual section 3.9, which step 9.7 points to. Payable towing and payable rental are then added in step 9.8 without any deductible taken from them.